**Just created my first plugin by API, and `served_version_id` and `latest_version_id` are identical. Did I miss a step?**

Nothing is missing. In the Claude Enterprise Plugins API, `POST /v1/organizations/plugins` stores the first version, makes it the served version (the one members are given) and returns the plugin, all in one call. With only one version, the served and newest IDs match. An example response includes these fields:

```json
{
  "served_version_id": "pluginver_01Km7tL4pR9xF5sU2zV3jP6q",
  "served_version_pinned": false,
  "latest_version_id": "pluginver_01Km7tL4pR9xF5sU2zV3jP6q",
  "organization_installation_preference": "available",
  "organization_installation_preference_inherited": true
}
```

In that example the plugin is not pinned to a version, and its organization-wide installation setting, `"available"`, comes from the marketplace's default. No separate version upload is required for the first release. The call requires the `write:plugins` scope.